**I remember all three images in the tunnel demo being locked to digests. Right?**

Only two are. The Compose file in the MCP tunnels quickstart for Claude Platform (research preview) pins the tunnel stack, meaning the proxy and cloudflared, by `@sha256:` digest:

```yaml
image: us-docker.pkg.dev/anthropic-public-registry/images/mcp-proxy@sha256:d243d30642d39857a0579e465cb3b9bf3ae7c1141e83143bb6856777a31467a5
```

```yaml
image: cloudflare/cloudflared@sha256:0e56c13c7058fcef9c4f0e7d83372f82330548dbf8f8b366f3d8b506526d93b2
```

The sample MCP server, `hello-mcp`, is the exception. It references an ordinary tag, and its command installs the `mcp` package before starting the script:

```yaml
image: python:3.13-slim
command: sh -c "pip install --quiet mcp && python hello_server.py"
```